A YAML file of saved queries drives the spend reports at a drone-mapping company. The file uses parameter names from the legacy Usage and Cost API, and a developer wants a rename list before pointing it at the Usage and Cost Analytics API (beta).

| Legacy | Usage and Cost Analytics API |
| --- | --- |
| `bucket_width` | `time_bucket_width` |
| `context_window[]` | `context_windows[]` |
| `account_ids[]`, `service_account_ids[]` | `actor_ids[]` |
| `group_by[]=account_id`, `group_by[]=service_account_id` | `group_by[]=actor` or `actor_type` |

An actor is the identity behind a request. The ID values in the file need no editing, because `actor_ids[]` takes the same tagged IDs that the two old filters took. Code that read an account or service account from the results now reads `actor.user_id` or `actor.service_account_id`. The first rename also changes behavior: `time_bucket_width` has no default, so queries that relied on the legacy `1d` default must set it explicitly.